Viewing another user's screen share in the Zoom Video SDK for Web is done with `startShareView(canvas, userId)`, while sharing one's own screen uses `startShareScreen(canvas)` to begin and `stopShareScreen()` to finish. Audio follows the same route: `startAudio()` starts it, `muteAudio()` mutes it, and `unmuteAudio()` unmutes it. The Zoom plugin's singleton hierarchy guide places each of these calls on the media stream, the object obtained from `client.getMediaStream()`.

```javascript
const stream = client.getMediaStream();
await stream.startAudio();
await stream.muteAudio();
await stream.startShareView(canvas, userId);
```